# Decision guide: where the artwork for a Slack GIF comes from

Anthropic's `slack-gif-creator` skill, kept in the `anthropics/skills` GitHub repository, is meant for requests such as "make me a GIF of X doing Y for Slack." It gives Claude constraints, validation tools and animation concepts for animated GIFs optimized for Slack. These questions follow its guidance on where the picture itself comes from.

**Did the user upload an image?** If so, the skill tells Claude to consider which of two things the user wants:

- *Direct use*, signaled by phrases like "animate this" or "split this into frames."
- *Inspiration*, signaled by a phrase like "make something like this."

The file is loaded with PIL, then either used as it is or kept as a reference for colors and style:

```python
from PIL import Image

uploaded = Image.open('file.png')
```

**Is the graphic being drawn from scratch?** Then the tools are PIL's `ImageDraw` primitives, the basic shape-drawing calls. Match the call to the shape:

```python
draw = ImageDraw.Draw(frame)

# Circles/ovals
draw.ellipse([x1, y1, x2, y2], fill=(r, g, b), outline=(r, g, b), width=3)

# Stars, triangles, any polygon
draw.polygon(points, fill=(r, g, b), outline=(r, g, b), width=3)

# Lines
draw.line([(x1, y1), (x2, y2)], fill=(r, g, b), width=5)

# Rectangles
draw.rectangle([x1, y1, x2, y2], fill=(r, g, b), outline=(r, g, b), width=3)
```

**Would an emoji font or a bundled graphic do instead?** The skill rules out both shortcuts. Emoji fonts are not to be used, since they are unreliable across platforms, and Claude is told not to assume that the skill contains pre-packaged graphics.